**Choosing a credential for the Anthropic Terraform provider**

The Anthropic Terraform provider needs a credential before `terraform init` and `terraform apply` are run. Its README lists three options, and the choice depends on where Terraform runs.

*Is Terraform running in a pipeline?* Use a workload identity federation profile. The profile should have the `org:admin` scope.

*Is a person running Terraform at a terminal?* Sign in with the `ant` CLI, a command-line tool, by running `ant auth login --profile admin --scope org:admin`. Follow it with `export ANTHROPIC_PROFILE=admin`, which selects the profile that the login named.

*Is neither of those possible?* Set the `ANTHROPIC_API_KEY` environment variable to an Admin API key. The README offers this route for users who can use neither workload identity federation nor an `ant` login.

| Situation | Credential | Setting |
|---|---|---|
| Pipeline | Workload identity federation profile | `org:admin` scope |
| Terminal | `ant` CLI login | `ANTHROPIC_PROFILE=admin` |
| Neither is available | Admin API key | `ANTHROPIC_API_KEY` |

The first two options rely on a profile, and both carry the same caution. `ANTHROPIC_API_KEY` and `ANTHROPIC_AUTH_TOKEN` are used ahead of a profile, so both should be unset whenever a profile is the intended credential. Someone who moves from an Admin API key to an `ant` login, for example, has to remove `ANTHROPIC_API_KEY` from the environment, or the provider will use the key first.